Two to five patents, the most plausible ones, receive a first-pass claim chart during a freedom-to-operate triage in the ip-legal plugin of Anthropic's claude-for-legal repository. Every independent claim in each of them is worked through one element at a time. The order is fixed: "Literal read first; flag doctrine-of-equivalents separately; flag indirect / divided infringement." This is the charting step of the fto-triage skill, which produces a first look for patent counsel.